Tomás, an infrastructure lead at a retailer, has been asked what to provision before an agent can work inside the company's build and release pipeline. His company also wants model traffic to stay on its existing cloud agreement.

Running Claude Code in CI/CD, as the AI-native SDLC playbook lays it out, needs four things:

1. A CI platform with the claude-code-action installed, or any runner able to call `claude -p`, the command that runs Claude Code non-interactively.
2. Model access. The API works, and Amazon Bedrock, Microsoft Foundry or Vertex AI are the routes when traffic has to remain on the organization's cloud agreement, which is Tomás's case.
3. MCP servers for the deployment targets, so that deployment actions reach the agent as tools.
4. A sandbox profile for agent jobs that carries no standing production credentials.